Settings will change often while a radio station tunes its playlist-research agent, so the engineer wants a configuration that she can adjust after the first install.

For a new Kubernetes install of self-hosted Claude Managed Agents, she saves this as `cma-server-values.yaml`, with her own registry, database address and version:

```yaml
earlierNames: false
release: 1.2.3
image:
  registry: us-docker.pkg.dev/my-project/cma
database:
  url: host=10.20.0.5 port=5432 user=cma_server dbname=cma_server sslmode=require require_auth=scram-sha-256
environments:
  - name: default
    namespace: cma
```

`earlierNames: false` is the setting for a new install. `image.registry` repeats the `REGISTRY` from the image build commands. `require_auth` is left out if the database doesn't store passwords as SCRAM.

The top-level `release` line is the one that matters for her goal, and it equals the images' `TAG`. The install works without it, but the `cma-server` chart then refuses any later `helm upgrade`, even one that only changes a setting.